By the time a user command starts under Anthropic Sandbox Runtime (srt) on Linux, it carries every sandbox restriction and also cannot create Unix sockets. It reaches that state through a fork, a `prctl()` call that applies the seccomp filter, and an exec of the command. Before those steps, a nested user+PID+mount namespace is created and `/proc` is remounted, with PID 1 in that namespace serving as a non-dumpable init/reaper. This is the second of srt's two seccomp stages, and the binary that performs it and holds PID 1 is `apply-seccomp`.